A consultant named Mateo has inherited a client's Terraform setup and is asked to summarize how each of the client's telemetry endpoints is configured to receive traces. He needs one place that gathers those settings.

In the Anthropic Terraform provider, which is in public beta, the `anthropic_beta_telemetry_destinations` data source returns destinations in `items`, and each one has a `traces` block holding the destination's settings for the traces it receives. It contains four read-only attributes:

- `content_mode` (String): what the exported spans contain.
- `enabled` (Boolean): whether the destination receives traces.
- `endpoint_url` (String): the full URL that the API posts traces to, or `null`.
- `max_content_bytes` (Number): the most bytes of content in one exported span, or `null`.

Mateo can build his summary with one column for each attribute of `items.traces`. Because all four are read-only, the data source reports these settings and does not set them.